**Email-agent demo, action template: how do I make a param optional with a fallback value?**

Set it in two places. In the email-agent demo (anthropics/claude-agent-sdk-demos), an action template is a TypeScript file with a `config` and a `handler`. The example templates give the property a `default` in `config.parameterSchema` and leave it out of `required`, which is an empty array when every parameter is optional. The handler then states the same default again when it destructures `params`. The CEO weekly summary template does this for `weeksBack`:

```typescript
parameterSchema: {
  type: "object",
  properties: {
    weeksBack: {
      type: "number",
      description: "Number of weeks to look back (default: 4)",
      default: 4
    }
  },
  required: []
}

// in the handler
const { weeksBack = 4 } = params;
```

Because the number is written twice, change both copies when you pick a different fallback.